Two files in the Anthropic SDK for TypeScript hold definitions that hand-written code should not duplicate locally. The file `src/lib/internal/types.ts` holds the `Simplify` type, and `src/internal/utils/promise.ts` holds `promiseWithResolvers`. Copying either into another place is an Important finding according to "This repository's own rules", the hand-written-code rules in REVIEW.md of anthropic-sdk-typescript.